Vault IDs, which match the pattern `vlt_*`, connect a Claude Managed Agents session to stored credentials. A vault supplies MCP credentials that refresh automatically and `environment_variable` secrets that are substituted at egress. The IDs are listed in the optional `vault_ids` array when the session is created. That field is create-only, and a session update request that sets it is rejected. In TypeScript:

```ts
await client.beta.sessions.create({
  agent: agent.id,
  environment_id: environmentId,
  vault_ids: [vaultId], // vlt_*
});
```